The Better Stack plugin for Claude names two related groups of tools on its page in the Claude plugin marketplace. Its dashboard and chart tools include `create_dashboard`, `add_dashboard_section`, `add_chart_to_dashboard`, `chart` and `chart_building_help`. Its chart alert tools include `chart_alert`, `chart_alerts`, `chart_alert_help` and `create_chart_alert`. Building dashboards is among the tasks that the plugin's description says an agent can perform in natural language.